**Q: I created our Linked billing app, so I expected the review verdict in my inbox. A coworker got it instead. Why?**

The email follows the action that started the review. For Linked billing apps in the Claude Platform OAuth beta, Anthropic usually emails the publishing result to the person who published the app. When the review concerns a change to a live app, it usually goes to whoever saved that change. Your coworker probably did one of those. The email is usual rather than guaranteed, so check the Claude Console too: when the publishing review ends, the app's page displays the result.